For a new brand name, a user can have Claude run a trademark clearance search and then act on what comes back. If conflicts turn up, Claude can be asked for alternative name options, and it can be asked to draft a trademark application with the best filing strategy given the search results. These requests are available with Haloo Trademark Clearance from the Claude marketplace.